**`query()` with an input generator**

`query()`, the V1 API of the TypeScript Agent SDK, handles multi-turn logic through an input generator passed as `prompt`. Code written for a basic prompt has to be restructured for this, and it must coordinate when to yield the next message. The generator is an `async function*` that yields user message objects.

```typescript
import { query } from "@anthropic-ai/claude-agent-sdk";

async function* createInputStream() {
  yield {
    type: "user",
    session_id: "",
    message: { role: "user", content: [{ type: "text", text: "What is 5 + 3?" }] },
    parent_tool_use_id: null
  };
  yield {
    type: "user",
    session_id: "",
    message: { role: "user", content: [{ type: "text", text: "Multiply by 2" }] },
    parent_tool_use_id: null
  };
}

const q = query({
  prompt: createInputStream(),
  options: { model: "claude-opus-4-7" }
});
```